A traffic recorder set up for a tax-free shop's translation kiosk stays empty. The developer exported `ANTHROPIC_BASE_URL` with the recorder's address, then tried `ant --base-url` as well, and neither sent the requests there.

The kiosk uses Claude Models on Google Cloud (Anthropic managed), the Claude API reached through a Google Cloud project, and those two settings don't apply to it. The SDK client for this offering ignores `ANTHROPIC_BASE_URL`. The `ant` CLI doesn't send this offering's requests to that variable's address or to the value of `--base-url`.

The offering has a base URL setting of its own: `ANTHROPIC_GOOGLE_CLOUD_BASE_URL`, or `--google-cloud-base-url` in the CLI. When unset, the URL is derived from the project, location, and workspace ID. Setting the base URL alone doesn't make the CLI use this offering. The project, workspace ID, or location must be set, and `GOOGLE_CLOUD_PROJECT` doesn't count.